**`scope` and `aud_tenant` limits**

`scope` and `aud_tenant` are optional fields on a `wag` credential, the workload authorization grant type in Claude Managed Agents (beta). `scope` lists the OAuth scopes to request, separated by spaces. It allows at most 512 characters and 16 values, and it excludes scopes that Anthropic reserves. `aud_tenant` identifies your account on the authorization server. It allows at most 256 characters, which must be printable ASCII with no spaces.